**Where the version lines fall in a move to Claude Opus 5.6**

Some Messages API migration tasks for Claude Opus 5.6 depend on the model that the code calls today. It helps to learn them as cutoffs.

The first cutoff sits at Claude Opus 4.6. Code on Claude Opus 4.6, Claude Opus 4.5 or Claude Opus 4.1 gets a lower price per token on Claude Opus 5.6, yet an identical piece of text can consume more tokens. Limits and estimates must therefore make room for larger counts. The same three models share an image task: an application that sends images should verify its costs again, and its coordinates too.

The second cutoff sits at Claude Opus 4.8 and takes in five models: Claude Opus 4.8, 4.7, 4.6, 4.5 and 4.1. An organization on one of these with a Priority Tier commitment has to work out its Claude Opus 5.6 capacity without counting on Priority Tier. Those five are also the starting points from which task budgets are worth a trial for agentic work. Task budgets are in beta.

A third task covers nearly everyone. If an agent uses context editing, confirm that it saves its tool results. That holds for Claude Opus 5.5, 5, 4.8, 4.7, 4.6, 4.5 and 4.1, and for Claude Sonnet 5.5 and Claude Sonnet 5. Claude Sonnet 5.6 is the one supported starting model left off that list.

As an illustration, a Claude Opus 4.7 agent picks up the capacity, task budget and context editing items but not the token count or image items. A Claude Opus 4.6 agent picks up all five, each where its condition is met.